**Dashboard specification: monitoring fast mode on the Claude API**

Fast mode is requested with `speed: "fast"`. It is in research preview for Claude Opus 5 and is not available on Claude Platform on AWS.

**Panel 1: usage against the fast mode limit.** Plot the values of the `anthropic-fast-*` response headers. Don't overlay the standard limits, because fast mode requests have separate rate limits, and those apply to every model with fast mode. Take the configured limits from the Rate limits page in the Claude Console.

**Panel 2: grouping.** Draw Claude Opus 5.6 and Claude Opus 5.5 as one stacked series. On platforms where both have fast mode, the two models share a single fast mode rate limit, so separate gauges would overstate the headroom.

**Panel 3: 429 count.** Exceeding a fast mode rate limit returns a 429 with a `retry-after` header. Chart the count and the wait in seconds.

**Panel 4: growth per minute.** A ramp limit caps how fast token usage on a model can grow, and it can apply to any model. Fast mode usage has ramp limits apart from those for standard-speed usage of the same model, so split this panel by model and speed. Show input and output as separate lines, since they are counted separately. For input, sum `input_tokens` and `cache_creation_input_tokens` and omit `cache_read_input_tokens`: cache reads don't count, which matches cache-aware input tokens per minute (ITPM).

**Annotation: access.** Mark which models came with a default fast mode rate limit. Some models have one for qualifying usage tiers, and for those no fast mode access request is needed.